**Novelty and obviousness screens compared: scope and red flags**

Anthropic's claude-for-legal repository includes an ip-legal skill, `/ip-legal:invention-intake`, that walks an invention disclosure through its screens in order. Each screen ends in one of three verdicts, `✓ clear`, `🟡 flagged — needs further look`, or `🔴 red flag`, with reasoning kept brief and unpadded. The first two screens ask different questions.

| | Screen 1: novelty signals | Screen 2: obviousness flags |
|---|---|---|
| Question | Does the disclosure describe something new? | Would a person of ordinary skill in the art (POSA) have arrived at this combination from what is known? |
| What it is not | A full novelty analysis, which requires a prior-art search | A § 103 analysis |
| Limit | Looks only at the disclosure's own description for self-evident problems; ambiguity is marked 🟡 for the search to settle | Flags for further investigation and never concludes obviousness or non-obviousness |

Novelty red flags come from how the disclosure describes itself. They are a known technique applied to a new domain, such as gradient boosting used to predict customer churn; "It's like [existing product] but for [X]" framing; a statement in the disclosure that competitors do something similar; and a feature of an existing public product with minor tuning.

Obviousness red flags call for further investigation. They are known elements combined in a predictable way; routine optimization, where an existing parameter is tuned for better results; a design choice with no functional advantage, whether aesthetic, ergonomic or stylistic; and "obvious to try," meaning one of a small number of identified solutions with a reasonable expectation of success.